Several trusted Go module hosts can be configured with one comma-separated value in a Claude Managed Agents (beta) sandbox on `limited` networking. The agent repeats the command in every session, before fetching the modules:

```bash
go env -w GOPRIVATE=tools.example.com,libs.example.com
```

If another host, whose module version is already cached, calls for skipping only the checksum lookup, the second setting has to repeat those names:

```bash
go env -w GONOSUMDB=vendor.example.com,tools.example.com,libs.example.com
```

Verification against `sum.golang.org` is off for modules covered by `GOPRIVATE` or `GONOSUMDB`, so untrusted hosts stay out of both.